**First stop for Voyage AI access: a MongoDB Atlas project**

You plan to call Voyage AI's embedding models or rerankers and have no credential yet. The place to go is MongoDB Atlas, where you either register or log in. From your project's navigation bar, open **AI Model APIs**. Click **Create model API key**, type a name for the key, and confirm with **Create**. What you receive is called a model API key, and it is the starting point for using Voyage AI models through Atlas.